A developer changes a few formulas by editing a workbook's underlying sheet XML, and asks how to make sure a typo in one of them gets caught. Anthropic's xlsx skill, in the anthropics/skills repository, gives a specific step: after editing sheet XML, delete each changed formula's `<v>` element, where its value is kept. The reason lies in how `recalc.py`, the skill's recalculation script, sorts its findings. Errors are reported, while formulas LibreOffice cannot evaluate go into a separate list called `not_computed`, which can appear even when the status is `success`. In the skill's words, "a mistake that keeps its value is listed, not reported." A typo that still has its old `<v>` would therefore not show up as an error.